**Q: Which whitespace changes are OK in already-sent text? My database collapses double spaces.**

Collapsing double spaces inside the text is the case that hurts. On Claude API models with preserved thinking (Claude Fable 5.1, Claude Opus 5.5 and Claude Haiku 5.5 among them), replayed `thinking` blocks must match the conversation that produced them, and interior whitespace counts. Turning `Order  42` into `Order 42` in an earlier message is an edit, so later reasoning is dropped (`drop_block`) or the request fails (`error`). Three text differences are tolerated: whitespace at the start or end of a text block, text blocks made only of whitespace, and content sent as a plain string in one request and as a single text block in the next. Store the interior of each text exactly as sent.